**`managed-settings.json` parse errors and Cowork cleanup**

`managed-settings.json` is a file that holds Claude Code's managed settings, where an administrator can set `cleanupPeriodDays`, the number of days a computer keeps inactive Cowork (local mode) tasks. If Claude Desktop can't parse this file under the HIPAA configuration (Claude Enterprise plans), it skips its task deletion check and deletes nothing. Claude Desktop behaves the same way when no managed value is set and the member's settings file either can't be parsed or sets an invalid value.